Choosing which version of a car-rental FAQ bot to ship is hard when the summary says only "v1 0.70, v2 0.74, v3 0.75". The bot uses the Claude API, and each version is a variant from a hillclimb: rounds of changes, each scored on an eval.

On an extra results page in Claude Platform's hillclimb workflow (a static HTML page beyond `report.html`), each variant gets a row containing:

- a one-line summary of the change;
- the held-out score, from the test split, with its interval;
- the train score;
- the guardrail and cost columns of the hillclimb status table.

The best variant is marked. All numbers are computed by script from the run's files, with `_state.json` supplying the split and the best variant, and a cost that could not be computed reads "not measured".